"Only talk about our wines" is the first line of the system prompt behind a wine shop's pairing helper, built on the Claude API. Visitors type anything they like into a chat box and see whatever Claude writes back. The developer plans to classify the helper as non-promptable because the prompt is so strict.

On Claude Platform, the prompt doesn't settle the classification. An offering counts as non-promptable only when the product itself enforces limits. A system prompt helps, but it isn't enough alone. The product also has to restrict what end customers (here, the shop's visitors) can send, what they can see, or both.

For the wine shop, one route is to restrict what visitors see: use structured outputs so that Claude returns product IDs, and have the shop's code look up and display the matching bottles.